A small travel review site must screen every incoming review against its written content rules, and the founder worries about the bill. The developer has a finished prompt that pairs each unsafe category with its definition and needs to pick a model and send the request. Anthropic's definitions-based content moderation example uses the Haiku model `claude-haiku-4-5-20251001` for lower costs. With the Python SDK, the Claude API call looks like this:

```python
response = client.messages.create(
    model="claude-haiku-4-5-20251001",
    max_tokens=200,
    messages=[{"role": "user", "content": assessment_prompt}],
)
```

Here `client` is the SDK client, and `assessment_prompt` is the string holding the review, the categories with their definitions, and the requested JSON format. The entire prompt travels as a single `user` message. The example sets `max_tokens` to 200 for a reply about one message, a JSON object with the fields `violation`, `categories` and `explanation`.